A test suite that takes twenty minutes holds up every conversation in Marcus's build assistant. In the interactive Claude Code terminal he presses Ctrl+B to push such work aside, and he wants the same control in his own app, plus a way to cancel the job afterward.

The `Query` object in the TypeScript Agent SDK provides both. `backgroundTasks(toolUseId?)` moves the running Bash commands and subagents that the turn is waiting on to the background, the same as pressing Ctrl+B. It requires TypeScript SDK v0.2.139 or later, and its `toolUseId` argument is optional. `stopTask(taskId)` stops a running background task by its ID.

```typescript
// q is the Query returned by query()
await q.backgroundTasks();

// later, taskId is the ID of the background task
await q.stopTask(taskId);
```

Marcus wires the first call to a "Run in background" button and the second to "Cancel".